# How to prepare for HTTP authentication with the official MCP Registry

The official MCP (Model Context Protocol) Registry, currently in preview, lets you prove ownership of a domain by serving a proof record at `/.well-known/mcp-registry-auth`. A proof record is one line of the form `v=MCPv1; k=...; p=...`, where `k=` names the algorithm and `p=` holds the public key. Work through these steps before you run `mcp-publisher login http`.

1. **Test the endpoint against the Registry's own requirements.** The Registry sends `GET https://<domain>/.well-known/mcp-registry-auth` with `Accept: text/plain` and `User-Agent: mcp-registry/1.0`. It expects `200 OK`, follows no redirects, accepts a body of at most 4096 bytes and allows 10 seconds for the whole request. The address must be public.

```bash
curl -sS -o - -w '\n%{http_code}\n' \
  -H 'Accept: text/plain' \
  -A 'mcp-registry/1.0' \
  https://example.com/.well-known/mcp-registry-auth
```

2. **Treat a local success as incomplete evidence.** Getting the file from your laptop does not show that the Registry can get it, because the hosted Registry makes its request from Google Cloud addresses. Repeat the test from another network if you can, and review any WAF rule, geo-block or IP allowlist in front of the domain.

3. **Read the `k=` field in the response.** Whatever algorithm it declares is the one that the `--algorithm` flag of `mcp-publisher` has to name at login.

4. **Replace an outdated record first.** When you have generated a new keypair that uses a different algorithm from the published one, put the new proof record in the `mcp-registry-auth` file and only then attempt the login again. With DNS authentication (`mcp-publisher login dns`), the equivalent step is updating the TXT record.